An agent built by a logistics developer must call one outside website, and the sandbox blocks it. He runs Claude Managed Agents with the NVIDIA OpenShell quickstart from `anthropics/claude-quickstarts`, where OpenShell denies network access that `policy.yaml` does not allow.

The fix is one rule per host under `network_policies`, naming the narrowest `binaries` (the programs the rule covers) and the narrowest `access` or `rules` that work. This rule gives `curl` read-only access to one host:

```yaml
  example:
    name: example
    endpoints:
      - host: example.com
        port: 443
        protocol: rest
        enforcement: enforce
        access: read-only
    binaries:
      - path: /usr/bin/curl
```

His choice of binary matters. An OpenShell rule matches a program or any of its parent processes, so a rule written for `/usr/local/bin/ant` also covers the agent's shell. The edit reaches new sessions only.